The Fullstory connector's listing on the Claude marketplace says that users can give Claude a standing job as a scheduled task. Its stated reason is that every answer links to the proof in Fullstory. Three such jobs are suggested: a silent-failure watch, bug scoping and an opportunity engine. Each one is recurring work that Claude carries out on the user's Fullstory data.